The estate-and-tax-brief skill in Anthropic's Claude for Financial Advisors plugin treats disagreement between systems as a material conflict. The custodian, the portfolio platform and the alts platform can each report titling or a beneficiary for the same account. If two of them contradict each other about what is actually on file, the skill tells Claude to stop and raise the matter with the advisor as a blocking question. Picking one value silently or footnoting the discrepancy is ruled out. This differs from the Step 5 comparison against the estate plan's intent.